**Can manage**, a custom role setting for the Security posture page in claude.ai, lets a member replace and delete comments, and that includes comments saved by other members. It also permits clearing an attestation, which has a permanent side effect: the attestation's comment is deleted. The deletion happens whoever does the clearing, and it cannot be undone.